Claude API versions, such as `2026-10-21`, cover all traffic to the Claude API: each request uses one, and none is unversioned. This holds even when the calling code never mentions a version. The Anthropic Python SDK call below names no API version, yet it uses the one that was current when the installed SDK's major version was released.

```python
from anthropic import Anthropic

client = Anthropic()

message = client.messages.create(
    max_tokens=1024,
    messages=[{"role": "user", "content": "Hello, Claude"}],
    model="claude-opus-5-6",
)
```